`Pinecone` is the Python client class from pinecone-client 3.1.0 that opens the connection to the Pinecone vector database in the Claude Cookbook tutorial "Claude RAG agents with LangChain v1", published March 14, 2024. RAG (retrieval-augmented generation) means the Claude agent pulls knowledge from stored documents, and Pinecone holds their embeddings. The constructor takes a Pinecone API key, and the resulting object, `pc`, is later used to list, create, describe and connect to indexes.

```python
from pinecone import Pinecone

PINECONE_API_KEY = "<YOUR_PINECONE_API_KEY>"
pc = Pinecone(api_key=PINECONE_API_KEY)
```